A failed federated or cloud sign-in from a GitHub workflow can come from an OIDC subject written in the wrong form, and a rename or a transfer of the repository can change that form. Under GitHub's default subject template, an older repository lacking immutable subject claims uses `repo:<owner>/<repo>`, and otherwise the subject is `repo:<owner>@<owner-id>/<repo>@<repo-id>`. Both forms come from the CI guide of the Claude Security plugin, whose GitHub Action relies on the subject to sign in.